# Decision Guide: When Confluence Attachments and Labels Need the v1 API

Confluence Cloud serves its v2 API under `/api/v2/` and its older v1 API under `/rest/api/`. The endpoint reference in the confluence-api skill of Anthropic's claude-tag-plugins repository uses v2 for most work on attachments and labels, and it lists four operations on them under v1.

**If the task is to put a file on a piece of content,** use v1: `POST /rest/api/content/{id}/child/attachment`. The request's `Content-Type` is `multipart/form-data`, and the file travels in the `file` field, optionally alongside `comment` and `minorEdit`. Include the header `X-Atlassian-Token: nocheck`, which is required. Reusing a filename produces a new version of the existing attachment.

**If the task is to fetch a file's raw bytes,** use v1: `GET /rest/api/content/{id}/child/attachment/{attId}/download`. Expect a 302 redirect and pass `-L` to curl. Choose this endpoint over the ad-hoc `/download/attachments/...` URLs, which the reference marks as deprecated.

**If the task is to add a label,** use v1, because the reference says there is no v2 write for labels yet. The body is an array of objects, each with a prefix and a name:

```
POST /rest/api/content/{id}/label

[{"prefix":"global","name":"howto"}]
```

**If the task is to remove a label,** use v1 again: `DELETE /rest/api/content/{id}/label`, with the label given in the `name` parameter.

**If the task is to list attachments or read labels,** v2 has the endpoints, for example `GET /api/v2/pages/{id}/attachments` and `GET /api/v2/pages/{id}/labels`.